**Getting a one-page morning briefing from calendar, inbox and channels**

Meetings, email and channel messages sit in separate places at the beginning of a workday. Claude Cowork can read the calendar, the inbox and the channels and condense them into a single-page briefing for the start of the day. A skill for this job comes with the Productivity plugin, and the user runs it as `/start`.